# Briefing: the synthetic analyst note in the knowledge wiki quickstart

**Where it lives.** The anthropics/claude-quickstarts repository includes a knowledge wiki quickstart, which reads a set of documents once into plain markdown in a Claude Managed Agents memory store and then answers questions from that wiki. Its worked example is M&A (mergers and acquisitions) due diligence. One piece of its example data is the file `managed-agents/knowledge-wiki/example_data/analyst_note_synthetic.md`.

**What it is.** The file opens with the label "[SYNTHETIC DOCUMENT — created for this demo, not a real research note]". It is written as a flash note from "Example Capital Research", a made-up firm, is dated May 14, 2024, and discusses Permira's offer for Squarespace. Its opinions and estimates belong to that invented firm.

**What it says about EBITDA.** EBITDA stands for earnings before interest, taxes, depreciation and amortization, and the note's point is that the term can carry more than one definition. A credit agreement's definition of Consolidated EBITDA can permit addbacks, meaning items added back to earnings, beyond those in the company's own non-GAAP adjusted EBITDA. The note lists transaction costs, changes in deferred revenue and other items that management treats as non-recurring. Two EBITDA figures for the same year can therefore differ.

**What it warns.** According to the note, neither of those figures is comparable to unlevered free cash flow, which it calls the metric the company's advisors emphasize. Its closing advice reads: "Investors comparing leverage math across sources should check which definition is in play before quoting a multiple."